**Troubleshooting: a bearer token does not work with Claude in Amazon Bedrock**

A bearer token (AWS's name for it is Amazon Bedrock API key) replaces request signing when you call the Messages API on the `bedrock-mantle` endpoint. When a token fails, work through these checks.

**Has it expired?** A short-term token ends at the earlier of two moments: its time limit of up to 12 hours, or the end of the AWS session that generated it. If that session closed after two hours, the token ended then too. A long-term token stops at its expiration date, if it has one.

**Is the region right?** A short-term token works only in the AWS region in which it was generated. Generate a new one in the region you are calling, using either the Amazon Bedrock console or one of AWS's token generator libraries.

**Does the identity hold both permissions?** A short-term token borrows the permissions of the IAM identity that generated it, and a long-term token those of the IAM user that owns it. In both cases that identity needs `bedrock-mantle:CallWithBearerToken` as well as `bedrock-mantle:CreateInference`.

**Is the token sent correctly?** With the Anthropic client SDK, place it in the `AWS_BEARER_TOKEN_BEDROCK` environment variable. Over direct HTTP, send it in the `x-api-key` header or as `Authorization: Bearer <token>`, and remove signing parts such as the `x-amz-security-token` header.